A tutoring startup pastes the same model ID, system prompt and tool list into every request for its algebra tutor. When someone edits the persona, nobody can tell which wording was live last week. The team wants one saved definition with a history, and asks whether choosing a particular Claude model would get them a generally available version of it.

Claude Managed Agents has agent configurations for this. An agent is a reusable, versioned bundle of model, system prompt, tools, MCP servers and skills. The team creates it once and references it by ID whenever a session starts, and an update that changes the configuration generates a new version.

Agent configurations are in beta on every model. Picking `claude-opus-5-6` over `claude-sonnet-5-6` or `claude-haiku-5-5` doesn't change that status. Whichever supported model powers the tutor, requests need the beta header `managed-agents-2026-04-01`.